Which permissions should a developer request for a pharmacy chain's promotion workflow? When a technician joins the inventory team, the workflow must switch them so that their Claude Enterprise (claude.ai) permissions come from their groups. When they leave the team, it switches them back to a standard member.

The two directions differ in the Admin API. Setting the role to `user` requires only the `write:members` scope. Setting it to `managed` requires `write:rbac_groups` as well, because a managed member's permissions come from the custom roles attached to their groups. The workflow's Enterprise Admin API key therefore needs both scopes. In the Python SDK:

```python
import anthropic

client = anthropic.Anthropic()

user = client.organization.users.update("user_01AbCdEfGhIjKlMnOpQrSt", role="managed")

print(f"role: {user.role}")
```

The call returns 400 if the member holds an administrative role, or if the identity provider manages roles.